**Which event holds the agent's actual words?**

*I'm iterating over a session stream from our self-hosted Claude Managed Agents server in Python, and several event types go by. I only want the reply text.*

Match on `agent.message`. Each of those events has a `content` list of blocks, and the text is in the blocks whose `type` is `"text"`:

```python
import os

from anthropic import Anthropic

client = Anthropic()
session_id = os.environ["SESSION_ID"]

with client.beta.sessions.events.stream(session_id) as stream:
    # send your message here, after the stream opens
    for event in stream:
        if event.type == "agent.message":
            for block in event.content:
                if block.type == "text":
                    print(block.text, end="")
```

This fragment only prints. A complete loop also needs exits: stop on `session.status_terminated`, and on `session.status_idle` unless its `stop_reason.type` is `requires_action`. Send your message after the stream opens, since it delivers only later events.